**A teammate told me fast mode is open to everyone on every Claude model now, with no access request. Is that right?**

That overstates it. Fast mode on the Claude API, which a request selects with `speed: "fast"`, skips the access request only where a default fast mode rate limit exists. Some models have that default, and it covers only the usage tiers that qualify. If your model has one and your organization's tier qualifies, you don't need to request fast mode access. Two further conditions are worth passing on to your teammate: fast mode for Claude Opus 5 is in research preview, and fast mode is not available on Claude Platform on AWS. Your own limits appear on the Rate limits page of the Claude Console.